**`name` versus `title` on an MCP resource link**

*I've always displayed `name` for MCP resources. Now I see a `title` field too. Which one belongs in my UI?*

Prefer `title` when it is present. In the Model Context Protocol 2026-07-28 schema, a `ResourceLink`'s required `name` is intended for programmatic or logical use, although past specs used it as a display name. The optional `title` is meant for UI and end-user contexts, written to be readable even by people unfamiliar with the domain's terminology.

When a link has no `title`, fall back to `name` for display. One exception concerns the `Tool` type: there, `annotations.title`, if present, should be given precedence over `name`.